Naming each part of the output is a prompting technique for variance slides in Claude Cowork. Stating the headline, drivers and outlook structure that the CFO expects means no fourth slide of filler, and separating non-recurring items (one-timers) answers what leadership asks first:

```
Build the three exec slides from the March variance workbook: a headline page with result vs plan, a drivers page with top movers above our materiality threshold and the known one-timers called out, and an outlook page with what carries into Q2. Match last quarter's deck layout and write the .pptx to the close folder.
```